**Q: My agent on the Messages API makes dozens of tool calls per question, and the bill is much higher than I expected. I assumed I only pay for the newest tool result each time. Isn't that how it works?**

No. An agent that uses tools through the Messages API sends everything again on every request: the tool definitions, the system prompt, the question, and every tool result so far. All of that is billed as input tokens, so you pay for old tool results repeatedly and the cost grows with each tool call.

Two features cut different parts of this cost. Programmatic tool calling keeps tool results out of what Claude reads by sending them to a script. Prompt caching makes a repeated prefix, such as your tool definitions, far cheaper to read again.